# How to prepare an MCP tunnel install managed by Argo CD in a locked-down cluster

Argo CD users configure the Claude Enterprise MCP tunnel stack with the Helm instructions, except where Anthropic gives steps specific to Argo CD. The same rule covers `kubectl apply`. The steps here assume tainted nodes and a cluster that denies egress by default.

**1. Look at any tunnel that already exists in claude.ai.** A **Beta** badge, the text **Beta token**, or a missing **Connect tokens** section on the tunnel's page marks it as a research preview tunnel. Such a tunnel has its own procedure for upgrading from research preview, so read that first.

**2. Read the chart's values.** Run `helm show values` with the tunnel chart's address to see all of them.

**3. Place the pods.** Tainted nodes call for `tolerations`. Add `nodeSelector` to keep the pods on those nodes.

**4. Limit the tunnel pods' outbound traffic.**

```yaml
networkPolicy:
  egress:
    enabled: true
```

Ask whoever runs the cluster whether its network plugin enforces NetworkPolicy. If it doesn't, this setting has no effect.

**5. Write rules for the chart's other pods.** Under default-deny egress, two more groups of pods need rules that you write yourself. Select them by the `app.kubernetes.io/component` label:

- `cert-renew` pods must reach DNS and the Kubernetes API server.
- `setup` pods must reach those two, and also either `api.anthropic.com` on port 443 or your forward proxy.

If the install is already running when you edit these values, apply the change afterward.